After months of uploading documents for Claude, an application may need to review what it has stored, look up a particular file, and remove the ones no longer in use. These housekeeping tasks correspond to three operations in the Files API: list, retrieve and delete. The same API also covers upload, use of a `file_id` in Messages requests, and download, the last only for files that skills or the code execution tool created.